**Q: Can a Claude Code custom slash command take a parameter, or do I need a separate file per value?**

One file is enough. A custom slash command is a `.md` file in `.claude/commands`, and its prompt can reference `$ARGUMENTS`. Claude Code replaces that placeholder with whatever arguments you pass when you run the command.

A prompt for merging a Git worktree can use it for both the name and the path:

```
Merge the $ARGUMENTS worktree in .trees/$ARGUMENTS
```

If you pass `feature_a`, the path becomes `.trees/feature_a`. If you pass `develop`, it becomes `.trees/develop`. The same command therefore serves every worktree, and you never edit the file just to change a name.